**Self-test: transcripts in hillclimb eval reports**

These questions cover the `Turn` type of the hillclimb state schema (v2), used by the eval report tooling in the Claude API skill. A `Turn` is one entry of the transcript shown in `report.html`.

**1. Which of these is not a valid `role`: `"system"`, `"tool"`, `"tool_result"`?**
`"tool"`. The five permitted values are `"system"`, `"user"`, `"assistant"`, `"tool_call"` and `"tool_result"`. The full shape is `{role, content, name?, thinking?, attachments?}`.

**2. Case `q17` includes one call to a `lookup_order` tool. How many trace entries does the exchange need, and in which file?**
Two, in `traces/q17.json`. The built-in adapter loads `traces/<id>.json` directly as a `Turn[]` list, so the call and its result each get an entry:

```json
[
  {"role": "tool_call", "name": "lookup_order", "content": "{\n  \"order\": 881\n}"},
  {"role": "tool_result", "content": "{\n  \"state\": \"shipped\"\n}"}
]
```

**3. Is `content` always markdown?**
No. It is markdown on system, user and assistant turns. On `tool_call` and `tool_result` turns it is a string holding the pretty-printed arguments or result, and the optional `name` identifies the tool.

**4. The model saved a chart midway through the run. Where is it recorded?**
In the `attachments` array of the turn that produced or consumed it. The report displays it under that turn's content.

**5. Should extended thinking be pasted into the assistant's `content`?**
It has its own field, `thinking`, on the assistant turn, and the report shows it as a block that can be collapsed.